A Conditional Access policy scoped to **All resources** can block the device-code sign-in flow, which becomes permitted when **Allow public client flows** is **Yes** on the Entra app for the Claude for Government Microsoft 365 connector. Scoping the policy to that app registration does not work, since Conditional Access looks at the resource a token is requested for, not the client requesting it. The connector in Claude Desktop functions with the flow blocked or unblocked.